Consider a task telling a Claude Managed Agents agent to read a file and post results through an MCP server. If the file was never mounted, or the server has no vault credential, the session finds out mid-run, flails and gives up. A missing tool or missing context ends the same way. The preventive step is called reconciling resources: before the first run, match each action to a configured tool or MCP server, each MCP server to a vault credential, and confirm that referenced files are mounted and hosts reachable.